Waking a self-hosted Claude Managed Agents worker from a webhook brings in one more credential, used to check the signature on each incoming webhook. That credential starts with `whsec_`. You do not have to hand it over in code, because `client.beta.webhooks.unwrap()` gets it from the process environment through the SDK. The variable to set is `ANTHROPIC_WEBHOOK_SIGNING_KEY`, and it is relevant only to setups that use webhook-driven wake.